**Q: A colleague told me the Databricks Genie connector shows visualizations inline in every client. True?**

Not as stated, because a condition applies. The connector's listing on the Claude marketplace ties the inline display to clients that support MCP Apps. Those clients render an interactive View, which shows three things inline: Genie's progress, its visualizations and its results. The listing makes no such statement about clients without MCP Apps support, so "every client" overstates it. The flow underneath is that Claude sends a natural-language question, and Genie searches enterprise data, writes SQL and returns an answer with deep links to the cited Databricks sources.